The MCP connector (beta) in the Messages API always leaves out images from Model Context Protocol (MCP) tools in four cases. The first is a request that lacks the `mcp-client-2026-11-21` header. The second is a tool that reports an error. The third is use of Claude Mythos Preview or a Claude 4.7 or earlier model. The fourth is a Microsoft Foundry deployment hosted on Azure. In each case a `text` block replaces the image.